Aiko has just added a code search plugin to Claude Code on her laptop and is about to type her first query. She stops to ask what has to be configured beforehand so that it can reach her company's search service.

For the Sourcegraph plugin for Claude Code, the first step is setting two environment variables:

```
SOURCEGRAPH_ENDPOINT
SOURCEGRAPH_ACCESS_TOKEN
```

The plugin connects to the user's Sourcegraph instance via MCP, and its usage instructions put these two variables ahead of everything else: set `SOURCEGRAPH_ENDPOINT` and `SOURCEGRAPH_ACCESS_TOKEN`, then try the commands and prompts. With both in place, Aiko can run `/sourcegraph:sg-search` for a search in natural language or keyword syntax, run `/sourcegraph:sg-file` to retrieve and summarize a file, or write a plain-language request in Claude Code.